**Question:** Does a parent-level `read:analytics` key exist for Claude, and do I have to be the parent organization's owner to make one?

**Answer:** It exists, and ownership isn't required: a parent organization owner or admin can create it. The key reports usage and cost across the parent organization.

Two conditions come first. A `read:analytics` key at the parent organization level is only available with Centralized Management, and the parent organization needs at least one organization on the Claude Enterprise plan.

To create it, open the API keys page of admin.claude.com (https://admin.claude.com/api-keys), under **Identity and access**. Click **Create key**, give the key a name, and select the `read:analytics` scope.